**Q: Cheapest way to keep Claude Fable 5.2 from spending tokens on reasoning?**

Lower the effort level. The effort parameter controls how deeply the model thinks; Claude Fable 5.2 supports all five levels and defaults to `high`.

There's no off switch. Adaptive thinking, where the model decides when and how much to think, is always on for Claude Fable 5.2. Sending `thinking: {type: "disabled"}` gets a 400 error no matter which effort level accompanies it. Claude Opus 5 is different: it allows that setting when effort is `high` or lower. If you're moving Messages API requests from Claude Opus 5, delete the field and use a lower effort level to control token spend instead.